**Code review: a chat and session tag report**

The change under review builds query strings for the Claude Usage and Cost Analytics API's beta tag reports (header `analytics-usage-cost-2026-08-24`). The `claude_apps` form includes tags on chats and sessions, and `cost_code` and `team` are the organization's own tag keys.

```
# Query 1, covering 14 days
group_by[]=tags.claude_apps[cost_code]&group_by[]=tags.claude_project[team]

# Query 2
group_by[]=tags.claude_apps[cost_code]&group_by[]=claude_project_id&time_bucket_width=1h
```

**Query 1 covers too many days.** Pairing a `tags.claude_apps[<key>]` grouping with another tag, even a project tag, brings in the limits for an added dimension, which cap the range at 3 days. Split the 14 days into shorter requests. The tag count is fine: both kinds count toward the five-tag limit, so this query uses two, and neither counts toward the five `group_by` dimensions.

**Query 2 has an unsupported bucket width.** Alongside `claude_project_id`, a `claude_apps` grouping needs `time_bucket_width` to be `1d` or absent. Outside these two differences, the grouping follows the same limits as a project tag. Breaking a limit returns `400`.

**Plan the Go port's names.** In the Go SDK, the filter is `Tags`, with keys and values nested under `ClaudeApps`. C# uses those same names, Java and PHP nest under `claudeApps`, and the `ant` CLI takes `--tags` with `claude_apps`.

**Confirm that members can use `cost_code`.** They can add it to chats and sessions only if List Project Tag Keys shows `allow_on_chats_and_sessions` as `true` (`AllowOnChatsAndSessions` in Go). That call needs an Enterprise Admin API key with the `read:project_tags` scope.